**What a wrapper function must accept to fetch a key config**

Tunde is writing an internal admin tool for a publishing company. One function fetches an organization's encryption key settings from the Claude API, and he needs to decide which arguments are mandatory and how long the input field may be.

The function wraps the Claude API's Get External Key endpoint, `GET /v1/organizations/external_keys/{external_key_id}`. It has exactly one path parameter, `external_key_id`, a string holding the ID of the External Key. Its maximum length is 2048, so Tunde can reject longer values before sending anything. The `anthropic-version` header is an optional string on this endpoint. His function therefore needs one ID argument, and it can treat the version as optional. A typical request still sends the header, for example:

```
anthropic-version: 2026-10-21
```